# Worked example: resolving an Azure DevOps bug through MCP elicitation

This example follows MCP SEP-2322 (Multi Round-Trip Requests, created 2026-02-03). The proposal is Final and kept as a historical record, so the current Model Context Protocol specification governs where they differ.

An `update_work_item` tool moves Bug #4522 to "Resolved". Two Azure DevOps custom rules apply: the "Resolved" state requires a Resolution, and a Resolution of "Duplicate" requires a "Duplicate Of" link. The server collects these fields by iterative elicitation (asking the user through the client, one round after another). It accumulates context in `requestState`, a string the client echoes back, so the final update needs no server-side storage.

**Call with id 1.** The arguments are `"workItemId": 4522` and `"fields": { "System.State": "Resolved" }`. Resolution is missing, and the server asks for it rather than failing:

```json
{
  "jsonrpc": "2.0",
  "id": 1,
  "result": {
    "resultType": "input_required",
    "inputRequests": {
      "resolution": {
        "method": "elicitation/create",
        "params": {
          "message": "Resolving Bug #4522 requires a resolution. How was this bug resolved?",
          "requestedSchema": {
            "type": "object",
            "properties": {
              "resolution": {
                "type": "string",
                "enum": ["Fixed", "Won't Fix", "Duplicate", "By Design"],
                "description": "Resolution type for this bug"
              }
            },
            "required": ["resolution"]
          }
        }
      }
    }
  }
}
```

No `requestState` appears here. The original arguments return on the retry, and nothing else has been gathered.

**Call with id 2.** The user picks "Duplicate". The client repeats the call and adds `inputResponses` alone, having no state to echo. That answer triggers the second rule, so the server replies with a second `input_required` result asking for the original work item's ID, this time with the resolution encoded in `requestState`.

**Call with id 3.** The user supplies 4301, and the update completes. One logical request has spanned two elicitation rounds and three separate JSON-RPC ids.